A veterinary clinic's scheduling app shows the receptionist two buttons, Yes and No, whenever the agent wants to take an action that needs a human's go-ahead. The developer has drawn the buttons but needs to pass the click back to the agent.

Claude Managed Agents (beta) takes that answer as a `user.tool_confirmation` event. Put the event ID of the tool call in `tool_use_id`, and set `result` to `"allow"` or `"deny"`. In Python, where `event` is the tool call event and `clicked_yes` holds the receptionist's choice:

```python
client.beta.sessions.events.send(
    session.id,
    events=[
        {
            "type": "user.tool_confirmation",
            "tool_use_id": event.id,
            "result": "allow" if clicked_yes else "deny",
        },
    ],
)
```

The spelling changes in other SDKs. The ID parameter is `toolUseId` in Java, `toolUseID` in PHP, and `ToolUseID` in C# and Go. C# and Go also capitalize the second field as `Result`.